# Practice postmortem: a worker restart unlinked a customer

*An illustrative incident for Linked billing, part of the Claude Platform OAuth beta.*

**What happened.** A team's own refresh worker sent a customer's refresh token to `auth.claude.com` and crashed before saving the answer. Two minutes later it restarted, read the same token from the secret store and sent it again.

**Why it was fatal.** The first request had replaced the token. A replaced refresh token that shows up more than 30 seconds later gets `invalid_grant` and ends the connection, the record that ties the customer's Claude organization to a user profile. All tokens were revoked, the status changed to **Unlinked**, and billing the customer was impossible until they linked again.

Not every `invalid_grant` does that damage. Inside the 30 seconds, a second or later resend gets the error and leaves the connection in place. So does a first resend of a token that was under 30 seconds old when it was replaced.

**What Anthropic's full refresh sample does differently.**

- It marks the stored tokens `on_hold` before the refresh token leaves the process, so a crash can't produce a second send.
- It takes a lock for each customer, from reading the stored tokens until the new ones are saved.
- It refreshes once the access token has under 10 minutes left.

**Action items after adopting the sample.**

1. Schedule the refresh function for every customer more often than every 10 minutes.
2. Implement `load_tokens()` and `save_tokens()` (the Python names) for the team's secret store.
3. Add a lock that all replicas share, since the sample's lock doesn't reach other replicas.
4. Add waiting and resending after a `429` or a `503` refusal, which the sample only reports as an error.
5. Add a pause, on every replica, of other customers' refreshes after a lost refresh.